The Claude Console page `platform.claude.com/spending/rate-limits` is where an Admin-role user on Claude Platform on AWS asks for higher rate limits or a higher tier. Click **Request higher limits**, fill in every field, then click **Send request**. Anthropic support answers at the contact email, and the organization gets one request every 24 hours. The form is closed to organizations with HIPAA readiness enabled, a Zero Data Retention (ZDR) arrangement, or customer-managed encryption keys (CMEK) turned on, even with the needed IAM actions. They see **Contact sales** or a sending error and give the same details to their Anthropic account representative or Anthropic support, as any organization may.